**Email Marketing Skills - Automations.app checks SPF, DKIM and DMARC, right?**

Right. Poptin's Email Marketing Skills - Automations.app plugin, listed in the Claude marketplace, audits deliverability, which is the question of whether sent email reaches its recipients. Its listing names SPF, DKIM and DMARC, three email authentication standards, as part of that audit. The deliverability audit sits alongside the plugin's other work, such as drafting newsletters and promotions and mapping welcome, abandoned cart and win-back flows, within a set of 21 skills.